A developer choosing Anthropic Terraform provider types that work on both Claude Models on Google Cloud (Anthropic managed) and Claude Platform on AWS can look them up by purpose.

- Workspaces: `anthropic_workspace`, `anthropic_beta_workspace`
- External keys: `anthropic_external_key`
- Telemetry destinations: `anthropic_telemetry_destination`, `anthropic_beta_telemetry_destination`
- Agents and environments: `anthropic_beta_agent`, `anthropic_beta_environment`
- Vaults and their credentials: `anthropic_beta_vault`, `anthropic_beta_vault_credential`
- Skills: `anthropic_skill`, `anthropic_beta_skill`
- Agent memory: `anthropic_beta_memory_store`, `anthropic_beta_memory`
- Compliance settings: `anthropic_compliance_settings`
- Models: the `anthropic_models` data source

The `beta_` types call beta APIs.